To get birthday-card verses for hundreds of themes, a greeting-card startup built its own thread pool and job table around single Claude calls. The Message Batches API replaces that machinery: it takes many Messages API requests in one submission, processes them asynchronously, and charges half the standard price. In the Anthropic Python SDK the call is `client.messages.batches.create`, and every entry in `requests` joins a `custom_id`, a label of the developer's choosing, to the usual Messages API `params`.

```python
import anthropic
from anthropic.types.message_create_params import MessageCreateParamsNonStreaming
from anthropic.types.messages.batch_create_params import Request

client = anthropic.Anthropic()

message_batch = client.messages.batches.create(
    requests=[
        Request(
            custom_id="verse-fishing",
            params=MessageCreateParamsNonStreaming(
                model="claude-opus-5-6",
                max_tokens=16000,
                messages=[{"role": "user", "content": "Write a birthday verse about fishing"}]
            )
        ),
    ]
)
print(message_batch.id, message_batch.processing_status)
```

The object that comes back exposes `id`, used later to poll and fetch results, and `processing_status`, the batch's current state.